**Why Claude Desktop asks before selecting a connection**

After clicking a link to a remote host, a Claude Desktop user is asked to confirm, and the SSH connection is selected only once they do. The reason is that the link could have been written by anyone. Desktop therefore limits its effects, and this confirmation is the user's chance to check the host and folder. The behavior applies to SSH links, the `claude://code/new` links that set `ssh_host`, in Claude Desktop v2.110.0 or later.